Four steps repeat on each turn of a TypeScript conversation loop built to survive very large contexts on the Claude API: add the user message, send the request, append all of the returned content, and extract the text for the caller. The history uses a beta type and the text lookup uses a type guard. The request enables compaction, the beta summarization feature for Fable / Mythos 5/5.1/5.2, Opus 4.6+ and Sonnet 4.6+.

```typescript
const messages: Anthropic.Beta.BetaMessageParam[] = [];

async function ask(question: string): Promise<string> {
  messages.push({ role: "user", content: question }); // 1
  const response = await client.beta.messages.create({ // 2
    betas: ["compact-2026-01-12"],
    model: "claude-opus-5-6",
    max_tokens: 16000,
    messages,
    context_management: { edits: [{ type: "compact_20260112" }] },
  });
  messages.push({ role: "assistant", content: response.content }); // 3
  const textBlock = response.content.find(
    (b): b is Anthropic.Beta.BetaTextBlock => b.type === "text",
  );
  return textBlock?.text ?? ""; // 4
}
```